Participants need the server's address and the shared bot secret, and they should not have the facilitator's key. The host therefore writes `EVENT_URL='https://<app-name>.fly.dev'` into the repo's `.env.event`, copies the value of `WORKSHOP_KEY` there under the name `LEADERBOARD_KEY`, and pushes, leaving `ADMIN_KEY` with the presenter. The address does not change afterward, and the volume holds the board snapshot. These are the steps that follow a Fly.io deployment of the Agent Battle event server from anthropics/cwc-workshops.